**I heard ABC Legal cut its total labor costs in half with Claude agents. Is that accurate?**

That overstates it. The figure that CTO Brandon Fuller and his team tracked as of July 2026 is a reduction of up to about 50% in the cost of the human tasks that some agents cover, measured before heavy optimization. It is an upper bound for particular tasks, not a company-wide saving. Two other numbers were tracked at the same date: the legal document delivery company had 50+ agents built with Claude Managed Agents in production, and about 310 employees across every department were using Claude for daily work.